**Q: How would I know the S&P Global earnings preview skill loaded its data properly, and what happens if a file turns out blank?**

After reading the files in Phase 7, the `earnings-preview-single` skill (S&P Global plugin, Anthropic's financial-services repository) has Claude print a summary listing all 11 intermediate files as loaded, each with its line or row count. The fixed format begins:

```
--- DATA FILE VERIFICATION ---
1. company-info.txt        ✓ loaded ([N] lines)
2. transcript-extracts.txt ✓ loaded ([N] lines)
3. financials.csv          ✓ loaded ([N] rows)
```

The list ends with `calculations.csv` as item 11. If any file is missing or empty, Claude is told to stop, tell the user which file failed, and not generate the report with missing data.